Priyanka's IT support shop uses Clay and has no Apollo account, so she asks whether lead searches will still run through a data tool. In the lead-finder skill of Anthropic's Small Business plugin, Clay is a peer of Apollo, and whichever of the two is connected runs the search. The approach stays the same and only the tool changes. Two Clay tools do the work:

- `find-and-enrich-company` finds the look-alike companies, the ones resembling her current customers.
- `find-and-enrich-contacts-at-company` finds the people at those companies.

Both are metered, which means each search consumes credits. For that reason the skill tells Claude to name the estimated credits before searching, so Priyanka sees the expected usage ahead of the run.